**`claude plugin list` has a note on one plugin: `The packages it lists are not installed`. Does that mean the plugin is dead?**

No, the plugin still loads. Claude Code shows that note when the plugin's dependency install left no `node_modules` directory, so the parts of the plugin that need the missing packages may not work.

The note appears both in `claude plugin list` and in the `/plugin` panel inside a session, and it comes in two wordings. `are not installed` means the install can run but didn't finish, so you can retry by updating the plugin. `were not installed, because ...` means the install can't run for that plugin, and the note names the reason.